An unfinished reply on a message thread (beta, server-side conversation) in the Anthropic Ruby SDK is continued in one of two ways. Normally you invoke `thread.send_message` and give it no messages. If a tool runner obtained from the thread stopped at that reply, you instead request a fresh runner, then apply to it every `add_tools` and `remove_tools` call made on the old one.

```ruby
thread.send_message          # usual case
runner = thread.tool_runner  # when a runner stopped there
```

Replies can stop short like this when the `resumption-2026-10-08` beta is in use and `resumption` is enabled.